# Decision guide: choosing the right control for PR Steward

PR Steward is an agent that watches GitHub pull requests, pushes commits for review feedback, and attempts to fix failing checks and resolve merge conflicts. The control to use depends on how far the change should reach.

| What you want | What to use |
| :- | :- |
| Keep it off a pull request from the start | A marker in the description when you open the pull request |
| Stop it on one pull request | Remove the `claude-pr-steward-watching` label, or comment `@claude stop` |
| Turn it off or limit it on every pull request that you open | Your PR Steward settings in **Settings > Code** on claude.ai |
| Set its behavior for everyone in a repository | `.claude/skills/steward/SKILL.md`, merged to the default branch |

**For a pull request that you haven't opened yet,** include this marker in the description:

```html
<!-- claude-pr-steward-disable -->
```

If you later want PR Steward on that pull request, remove the marker before you start it.

**For one where it's already watching,** use the label or the comment. `@claude stop` must be the whole comment.

**For all of your own pull requests,** use settings. The option that you select there, together with the **Include your draft PRs** toggle, is checked before PR Steward reads any instructions, and that check concerns whether it starts.

**For team-wide rules,** such as which kinds of work PR Steward takes on, write the repository file. Save it at exactly `.claude/skills/steward/SKILL.md` and merge it to the repository's default branch.